**Decision guide: administrative changes in Confluence Cloud**

The confluence-api skill in Anthropic's claude-tag-plugins repository lists separate endpoints for access, configuration and removal. The right one depends on what is being changed. Paths beginning `/rest/api/` are the v1 API, and `{key}` is a string space key such as `ENG`.

**Should a user or group gain a right across a space?** Use `POST /rest/api/space/{key}/permission`. The subject's type is `user` or `group`, and the operation's target is `space`, `page` or `blogpost`.

```
{"subject":{"type":"user"|"group","identifier"},
 "operation":{"key":"read"|"create"|...,"target":"space"|"page"|"blogpost"}}
```

**Should a grant be withdrawn?** `DELETE /rest/api/space/{key}/permission/{id}` revokes it.

**Does the limit apply to one page only?** Page-level view and edit restrictions have their own v1 endpoint, `/rest/api/content/{id}/restriction`, which supports GET and PUT.

**Is a space setting changing?** Values such as `routeOverrideEnabled` are read and written with GET and PUT on `/rest/api/space/{key}/settings`.

**Is it the space theme?** `/rest/api/space/{key}/theme` supports GET, PUT and DELETE.

**Should content go to the trash?** An ordinary DELETE, such as `DELETE /api/v2/pages/{id}`, does that. Content deletes are soft by default.

**Should content be removed for good?** Add `?purge=true`. Two conditions apply: the caller must be an admin, and the content must already be in the trash. Permanently removing a live page therefore takes two requests, a plain DELETE first and a purge afterwards.